**`login_notice`, `models`, `managed`, `telemetry` and `load_test_mode`**

These optional parts of the Claude apps gateway's `gateway.yaml` take defaults when omitted:

- `login_notice` is a notice developers see when they sign in.
- `models` and `auto_include_builtin_models` define an admin-curated model list and per-upstream IDs.
- `managed` assigns managed settings policies by identity provider (IdP) group.
- `telemetry` forwards OTLP data to an observability stack.
- `load_test_mode` allows load testing the gateway without calling a model provider.